During a pilot, a help desk technician at a university signed her laptop in to a trial organization, and Claude Desktop carried her old sessions over. Now the real organization is live in the Enterprise Admin Console. Her colleagues see their history after signing in and restarting, but nothing gets copied over on her machine.

This is expected behavior. Automatic import, which copies a user's earlier Claude Desktop work into an admin console organization, runs once on each device. A device that already migrated into another admin console organization, such as a test organization, doesn't migrate again.

There is still a way to bring her work in: the administrator can let her import earlier sessions instead. Anyone planning a pilot should expect the same result on every device that migrated into the test organization.